**The 10MB stdin cap in `claude -p`**

Stdin piped into `claude -p`, Claude Code's non-interactive mode, has a cap of 10MB. Going over it makes Claude Code exit with a clear error and a non-zero status, so a calling script can detect the failure. Larger inputs take a different route: write the content to a file, then mention that file's path in the prompt rather than sending the content through the pipe.